A `cache_control` breakpoint placed after an `advisor_tool_result` block in a later request produces a cache hit, just as it would after any other content block. That block holds the guidance an advisor model returns to the executor model through the Claude API's beta advisor tool. The hit occurs for both result variants, `text` and `encrypted_content`, because the executor's prompt always contains the advice in plaintext. This is executor-side caching. It operates independently of advisor-side caching, which is switched on by the `caching` field of the tool definition.